**Q: Reviewing a teammate's shell script for our self-hosted Claude Managed Agents server. It was built from cURL samples and has `https://api.anthropic.com` hard-coded. Is that a problem?**

Yes. A request to that address goes to Anthropic, not to your server, and it carries your credential along with it. Wherever a cURL sample contains `https://api.anthropic.com`, swap that address for `$ANTHROPIC_BASE_URL`, with your client pointed at your own server.

Check every call in the script. A cleanup that archives a session and later deletes it makes more than one request, and any line left with the Anthropic address sends the credential to the wrong place. Make the replacement before the script is run, not after.